Before approving a dependency bump, Ingrid, a lead engineer whose team runs Claude workloads on Google Cloud, asked a junior developer what the late-November PHP client release changed for them.

Anthropic PHP SDK version 1.14.0, released on 2026-11-24, added three API features. Two concern Google: it added Google-managed data controls for Google Cloud projects, and Google-managed data controls for user profiles. The third was support for compliance review cases, notices and items.

Ingrid's team would need version 1.14.0 or later to work with any of these from PHP. A related addition came in version 1.19.0 (2026-12-09), which named the compliance review case action refusal, so code that acts on review cases and handles that refusal by name should target 1.19.0 or later.